**Mixing identifiers from different Anthropic APIs**

An application that works with several Anthropic APIs may end up with two identifiers for one organization: the `org_`-prefixed value that most of them use, and the bare `uuid` that the Claude Compliance API treats as canonical. Filtering Compliance API results needs no conversion between them on the Activity Feed, on chat and message retrieval, or on the remote session list. In all three places, whichever form is at hand can go into `organization_ids[]`.